**Failing requests in an unpinned Claude Code setup on Google Cloud**

Requests that fail in a Claude Code setup on Google Cloud's Agent Platform (the service once called Vertex AI) can have a simple explanation when no model version has been pinned. Raising the quota resolves this case, and so does pinning a model version, which means assigning a specific Agent Platform model ID to an alias. The underlying cause is a project with no quota for Claude Code's default model.